Republishing on your own isn't an option once Anthropic turns down a Linked billing app submitted in the Claude Platform OAuth beta. What you do retain is your test setup. Organizations linked by test users stay connected, and the list of those users remains open to additions and removals, the same as while the review was running. The Claude Console labels this outcome **Not approved**.